To compare an AI support agent with the human team, or to get numbers on CSAT (customer satisfaction), resolution time, first response and volume, a team on the Richpanel helpdesk can ask Claude once and receive a report. This one-request reporting is among the capabilities that Richpanel lists in the Claude marketplace for its connector, Richpanel AI.